**Pre-launch checklist: per-user MCP access with vaults**

Work through these five items before releasing an agent on Claude Managed Agents that acts for individual end users. Vaults are in beta and need the `managed-agents-2026-04-01` header. A vault is the collection of credentials that belongs to one end user.

☐ **Each session names its user's vault.** The vault reference is a per-session parameter, passed as the `vault_ids` list. In the Python SDK:

```python
session = client.beta.sessions.create(
    agent=agent.id,
    environment_id=environment.id,
    vault_ids=[vault.id],
    title="Alice's Slack digest",
)
```

☐ **Lists of several vaults are ordered on purpose.** If two vaults in `vault_ids` both hold a matching credential, the earlier vault supplies it. Put the vault that should take precedence first.

☐ **Structural values are final.** Check `mcp_server_url`, `secret_name`, `token_endpoint` and `client_id` before creating a credential. These four lock at creation, so a typo cannot be patched with an update. Correcting one means archiving the credential and creating another.

☐ **Someone hears about failed refreshes.** The platform periodically re-resolves credentials, and for the `mcp_oauth` type that step also renews an expired access token. An invalid refresh token or an irrecoverable OAuth server error produces the `vault_credential.refresh_failed` event. Subscribe to that webhook to be notified.

☐ **The backend can look up both IDs.** Diagnosis of a failed refresh goes through `POST /v1/vaults/{vault_id}/credentials/{credential_id}/mcp_oauth_validate`. The path needs the vault ID as well as the credential ID, and the reply is an object of type `vault_credential_validation`. Confirm that your code can produce both values for any user.

Credentials are stored as provided and are not validated until session runtime, so a successful create call does not prove that a token works. Run one real session per MCP server as the last check.